Whenever a new AI model is announced, Rafael, a structural biologist, reads the published scores and still cannot decide whether to try his stalled analyses again. Sometimes he loses an afternoon to unplanned tinkering.

AI Fluency for Scientists (beta), a Claude Academy course, recommends building a personal benchmark. New models come out often, the course notes, and their public scores say little about a scientist's own work. Its last section, "Set benchmarks for the progress that matters to you," gives a repeatable way to measure whether AI is improving at the tasks the scientist cares about, and to decide in advance what to do when it is.

The benchmark built in the course has five tasks. With it, Rafael could tell in minutes whether a new model is better at his work.